**Q: I'm reviewing what the Sisense connector can do with dashboards before our analysts start using it in Claude. Which tools cover that?**

Sisense MCP lists nine dashboard tools:

- `loadDashboard`
- `createDashboard`
- `addDashboardWidgets`
- `removeDashboardWidgets`
- `replaceDashboardWidgets`
- `addDashboardFilters`
- `addDashboardNarration`
- `updateDashboardTitle`
- `updateDashboardRowHeight`

With the connector, users can open an existing dashboard or build one from charts in the chat, then filter it or add an AI summary. Names like `createDashboard` and `removeDashboardWidgets` don't imply changes to your instance, because dashboards are drafts in the chat and are never saved to Sisense.